A property manager named Tomasz built an Agent Skill that drafts tenant letters. He pasted every letter layout into `SKILL.md`, the skill's main instruction file, including a long lease-renewal packet that comes up only occasionally. The agent now reads all of it on every run.

Agent Skills give output templates two homes. A short template can stay inline in `SKILL.md`. A longer template, or one needed only in certain cases, belongs in the `assets/` directory, with a reference from `SKILL.md` so that it loads only when needed. Tomasz keeps his five-line repair notice inline and moves the renewal packet into `assets/`. In its place he leaves one line saying when to use it:

```markdown
For lease renewals, use the template in `assets/lease-renewal.md`.
```